A museum's web developer is prototyping an exhibit guide that runs in the browser, plus a small script that drafts wall labels. The museum buys Claude through AWS, and signing each request the AWS way feels too heavy for either piece.

Claude Platform on AWS normally authenticates with SigV4, the AWS request-signing scheme. It also supports short-term API keys for cases where SigV4 isn't practical, and browsers and simple scripts are typical examples.

There are two steps. First, mint a key with the token-generator package for your language. Second, pass the key as `api_key` on the client. In the Python label script, with the minted key held in `short_term_key`:

```python
from anthropic import AnthropicAWS

client = AnthropicAWS(api_key=short_term_key)
```

The region and workspace ID are still required, here through `AWS_REGION` and `ANTHROPIC_AWS_WORKSPACE_ID`. A short-term key lasts 12 hours at most and can expire sooner.